**Letting users create remote machines from Claude Desktop**

A team with its own command-line tool for making remote machines can offer that tool inside Claude Desktop. The user's computer runs the command, Desktop reads the host it prints, stores an SSH connection for it and opens the connection. The setting behind this is `sshHostCommands`, which requires local sessions to be on and the version and account named in the settings reference. Cleanup isn't included: machines stay up, possibly accruing cost, until removed with the team's tool. That also holds for a machine that the command made but whose host Desktop failed to save.